A coding agent that copies existing code when it could merge it may be treating the code base as another person's property. Claude Fable 5.2 tended to build on the structure it found, duplication included, when Anthropic's small coding tasks left the owner unstated or named someone else. Told that the code was its own, the model frequently merged duplicates and at times fixed related problems unasked. The variable behind both patterns is stated code ownership.